A publishing house joined early when it connected Claude to its manuscript tracker. Now a credential has turned up in a shared document, and the administrator sees a **Beta** badge on the settings page and assumes it decides the procedure.

For a research preview MCP tunnel in claude.ai, the badge only tells an Owner to start with the research preview steps. The actual response depends on the banner or token shown on the tunnel's page under **Organization settings > Tunnels**. A banner reading "This is a beta tunnel" leads to steps that archive the tunnel permanently. A page that says "Use connect tokens for this tunnel" or shows a **Beta token** leads to a different set of cases, including rotating an exposed Beta token. The administrator reads the banner or token before acting.